**The diff panel in Claude Code used to pop up by itself when Claude edited files, and now it never does. What decides this?**

Most likely you closed it. After you close the diff panel, it remains closed for the current session and later ones until you run `/diff` again.

Otherwise, width decides. The panel opens unprompted when Claude begins editing files if your terminal has at least 144 columns. Once you've opened it yourself with `/diff`, later sessions show it at Claude's first file edit in any terminal wide enough to hold it. The panel needs at least 110 columns, fullscreen rendering, a git repository, and Claude Code v2.1.287 or later.